An analyst starting a shift in a security operations center receives a list of suspicious indicators with nothing explaining who is behind them or how they relate to the company's software. Anthropic's cybersecurity page describes a use case for this, called "Build threat context," whose aim is to give scanning and response a map to work from.

Anthropic describes two steps. First, Claude derives a threat model from the team's codebase and past vulnerabilities. Then it enriches the raw indicators with infrastructure links, attribution and ATT&CK mapping, so that analysts start with context rather than a bare list. Two open-source tools are associated with this use case: the Threat Model skill and the Threat Intel Enrichment agent.